Which role you need for creating vaults and credentials depends on the workspace where your Claude Managed Agents agents run. Outside the Default Workspace it's the Workspace Developer role; inside it, the `developer` organization role is enough. That permission is a prerequisite for workload authorization grants (WAG), which are in beta on the Claude API and available by request. For authentication, a Developer API key, CLI sign-in or Workload Identity Federation is accepted. One credential type is excluded from this setup: the Admin API key.